supersql-check-numbers, a skill in the Supersql plugin for Claude, is about wrong numbers in SQL. The cases its listing names are totals that are too high, rows that are missing, two reports that disagree, and a dashboard that does not match Stripe or the spreadsheet. It covers how to find the cause in a few queries, with joins that repeat rows as one example.